**What actually happens in an Auto mode task in Claude Desktop once the Microsoft 365 send and calendar tools are allowed?**

With a send tool of the local Microsoft 365 connector (or `outlook_delete_event`, `outlook_respond_to_event`, or `outlook_set_vacation`) set to `allow` in `toolPolicy`, Auto mode's safety classifier checks each of Claude's calls in the task. A call that passes runs without a prompt, which means Claude can send an email that nobody has read. A call that doesn't pass is refused, and after the classifier refuses several calls in a row, Claude asks the user.

The check doesn't extend to tasks in Manual or Accept edits mode or to Chat conversations, where the `allow` removes the prompt with no classifier review. Tasks offer Auto mode only if `autoModeEnabled` is `true`.